**Q: My AI agent has two habits that drive me up the wall. It builds something other than what I meant, and it's far too wordy. Does Matt Pocock's Skills have anything for either one?**

It has an answer for each, according to its Claude marketplace listing. The Matt Pocock's Skills plugin lists misalignment as a failure mode of working with AI agents, and the remedy is grilling: a session that stress-tests your thinking so that intent is clear before building starts. It lists verbosity as another, and tackles it by having you build domain language through `CONTEXT.md` and ADRs. So grilling is the tool for clarifying what you want, while `CONTEXT.md` and ADRs are how the project's language gets established.